The single-cell-rna-qc skill helps Claude users with three tasks on single-cell RNA-seq data. It lets them assess data quality quickly, identify and filter low-quality cells, and generate standard quality control (QC) visualizations. Users get these results without writing code from scratch, whether they add the skill to Claude Code or to Claude.ai.